Personal Finance links a user's financial accounts to Claude through Plaid, a network that connects apps to banks, and those accounts are usable in chats. There Claude reads them without asking each time, unless the user changes the Plaid setting for chats. Linking and unlinking are treated differently: Claude asks before it links or unlinks a bank in a chat. Personal Finance is in beta on Pro, Max, and Ultra plans in the US only.